**As someone who reviews trial data for a living, I want to know how much context asset-comps keeps around a competitor's efficacy and safety numbers.**

The asset-comps skill in anthropics/life-sciences stores this in `findings.json`, its Phase 2 research file. A competitor's `efficacy` is a list, and each entry records the `primary_endpoint`, the `population` and line of therapy, the `comparator`, the `result` as specific numbers with a confidence interval (CI) if available, the `trial` by NCT number or name, and `head_to_head` as true or false.

`safety` is a single object. It names the trial or the label, the population and line of therapy, and the comparator. Key adverse events are listed in `key_aes`, each with its incidence, and `black_box` takes true, false or none:

```json
"key_aes": [{"ae": "[name]", "incidence": "[X%]"}],
"black_box": "[true/false/none]"
```